A manufacturer wants an agent to analyze machine logs on a server in its plant network. That network accepts no incoming connections, and the developer has started drafting a request to open a port so that Anthropic can send jobs in.

He can drop the request. Self-hosted sandboxes in Claude Managed Agents (environments with `config.type: "self_hosted"`, where tools run in your own container) use outbound-only connectivity. A worker, which is the process he runs to pick up and execute work, long-polls Anthropic's work queue. Every connection starts on his side, and Anthropic never dials into the network.

What the plant server needs is the ability to reach Anthropic from the inside. Once it has that, he starts the worker with the SDK's `EnvironmentWorker.run()` or with the CLI command `ant beta:worker poll`.